**What survey results show, and who can be identified**

Bilal, an operations manager at a catering company, launched a Claude Enterprise survey on Tuesday and needs something for Thursday's meeting. A chef also asks him whether her comments can be traced back to her.

He doesn't have to wait for the end date, because results under Analytics > Surveys update while the survey is live. He sees the response rate, a breakdown by surface and group, bar charts for multiple-choice questions, and a feed of written answers that he can filter by group. Results can be exported to CSV.

His answer to the chef is yes: responses aren't anonymous, since the export includes each respondent's email. Responses go to the organization's admins, and Anthropic accesses them only as needed to run the service. Regulated data such as PHI should not be put in responses.